Tomás is an engineer building an analytics pipeline for a trading desk. The news he has tried so far comes as loose text written for people, and his software struggles to use it. He needs a feed that programs can read and that follows market events.

MT Newswires, a plugin in the Claude marketplace, makes a claim aimed at this problem. The company says the news from its MCP server, the component that delivers the feed, is "structured and machine-readable." It also says the news integrates into AI, trading and analytics systems, the three kinds of system it names.

According to MT Newswires, the result is scalable, reliable, event-driven intelligence drawn from its global newsroom. For Tomás, the relevant points are the machine-readable form and the stated fit with analytics and trading systems. These are MT Newswires' own statements about its product.